An environment key authorizes the SDK worker of a Claude Managed Agents self-hosted sandbox and covers a single environment's work queue. Create it with "Generate environment key" in the Console, then give it to both the client and `EnvironmentWorker`. Python uses `auth_token=` and `environment_key=`; TypeScript uses `authToken` and `environmentKey`.

```python
import os
from anthropic import AsyncAnthropic

environment_key = os.environ["ANTHROPIC_ENVIRONMENT_KEY"]
client = AsyncAnthropic(auth_token=environment_key)
# EnvironmentWorker also takes environment_key=environment_key
```

Console-generated environment keys don't work on Claude Platform on AWS or on Claude Models on Google Cloud (Anthropic managed). Workers there use AWS IAM or an AWS-Console-generated API key, or Google Cloud credentials, respectively.